**Briefing: how Enterprise Search puts its philosophy into commands and skills**

*Principle.* Anthropic's Enterprise Search plugin, published in the anthropics/knowledge-work-plugins GitHub repository, is built on the idea that every tool a company uses forms part of a single searchable knowledge base. A query goes out to all connected sources and comes back as a synthesized result. The plugin's README takes the position that company knowledge shouldn't be locked in silos, and it ends with the instruction "Search everything at once."

*Sources.* Each source is a tool connected through MCP. The README suggests starting with chat, email and cloud storage, then adding a wiki, a project management tool and a CRM as needed.

*Commands.* Two slash commands apply the principle. `/search` sends one query across all connected sources and accepts the filters `from:`, `in:`, `after:`, `before:` and `type:`, which are applied across each tool's native query syntax. `/digest` produces a daily or weekly summary of activity across all sources, highlighting action items, decisions and mentions of the user.

```
/enterprise-search:search from:sarah about:budget after:2025-01-01
/enterprise-search:digest --weekly
```

*Skills.* Three skills support the single-query approach. Search Strategy breaks a natural language question into targeted searches for each tool and falls back gracefully when one is unavailable. Source Management tracks which MCP sources are available, manages their priority and handles rate limits. Knowledge Synthesis merges the results into coherent answers and summarizes large result sets.

*Where it runs.* The plugin is designed primarily for Cowork, Anthropic's agentic desktop application, and it works in Claude Code as well.